Extra care in cross-matter settings is prompted, in the employment-legal plugin of Anthropic's claude-for-legal repository, by marking a matter as heightened. The other two choices are standard and clean-team. A user picks among these three confidentiality levels during the intake interview that the plugin's matter-workspace skill conducts whenever a new workspace is opened for a client or engagement.